# Deprecation and retirement on the Claude API: four cases from early 2026

A model leaves the Claude API in two steps. A deprecation announcement gives a future retirement date and names a successor. Retirement is the point at which requests to the model begin returning an error. Announcements from February to April 2026 illustrate both steps.

**Retired outright.** On February 19, 2026, Anthropic retired Claude Sonnet 3.7 (`claude-3-7-sonnet-20250219`), and every request to it returned an error from then on. Claude Haiku 3.5 (`claude-3-5-haiku-20241022`) was retired that day on the Claude API only, and it stayed available on Amazon Bedrock and Google Cloud. The suggested upgrades were Claude Sonnet 4.6 for Sonnet 3.7 and Claude Haiku 4.5 for Haiku 3.5. Researchers could apply for continued access through the External Researcher Access Program.

**Deprecated in February.** Claude Haiku 3 (`claude-3-haiku-20240307`) was deprecated on February 19, 2026, with retirement set for April 20, 2026, and Claude Haiku 4.5 recommended in its place.

**Deprecated in April.** On April 14, 2026, Claude Sonnet 4 (`claude-sonnet-4-20250514`) and Claude Opus 4 (`claude-opus-4-20250514`) were deprecated, with Claude API retirement scheduled for June 15, 2026. Anthropic pointed Sonnet 4 users to Claude Sonnet 4.6 and Opus 4 users to Claude Opus 4.8.

**A beta feature with its own end date.** On March 30, 2026, Anthropic announced that the 1M token context window beta for Claude Sonnet 4.5 and Claude Sonnet 4 would retire on April 30, 2026. Afterward the `context-1m-2025-08-07` header would do nothing on those models, and requests above the standard 200k-token window would fail with an error. The way to keep 1M context was Claude Sonnet 4.6 or Claude Opus 4.6, at standard pricing and without a beta header. Sonnet 4 therefore carried two deadlines: April 30 for its long context and June 15 for the model.